An engineering manager suspects his teams are stalling somewhere between planning and release, but the evidence is spread across tickets, chat threads and a staff database. He wants an example of someone pulling those together.

Zapier did something close, according to Anthropic's post of April 9, 2026. The company connected Claude Cowork to its org database, Slack and Jira to surface engineering bottlenecks. It got back three things: a dashboard, team-by-team analyses and a prioritized roadmap. Product and Design Ops at Zapier then copied the approach for themselves. The manager's version would follow the same shape, connecting Claude Cowork to the systems that hold his people data, conversations and tickets, with the aim of finding where engineering work slows down.